# Questions about custom Claude skills that include scripts

A custom skill gives Claude a `SKILL.md` file of instructions, and it may also carry reference files and scripts. These questions come up once a skill includes code.

**Is there a working example of a skill with scripts?**
Yes. The `pdf` skill in Anthropic's skills repository (github.com/anthropics/skills) combines three kinds of material: instructions, two reference files for less common tasks, and a `scripts/` folder. Claude runs the scripts in that folder to fill forms and extract tables.

**How can I compare results with and without my skill?**
Run `skill-creator`, the Anthropic skill that tests other skills, in Cowork or in Claude Code. In those two products it runs your test prompts with the skill and runs the same prompts without it as a baseline, all in parallel. It then adds pass rates, timing and token counts, so the two sets of runs can be compared.

**How do I get `skill-creator` in Claude Code?**
You install it there as a plugin.

**My skill depends on a connector. Can people install both at once?**
Build a plugin that contains the skill and the connector, which is the component that provides live data from another service. A plugin is also the answer when you want several skills installed together.

**What happens if I submit the plugin to the directory?**
Anthropic checks the plugin before it's listed.